Floor-plan sketches are the newest input for a home-renovation estimator written in Python. The app already stores PDF quotes for Claude, and its developer expects pictures to need a separate upload routine.

They don't. The Files API on Claude Platform, which stores a file so that Messages API requests can reference it by ID, takes an image through the same call as a PDF. Pass `file` a `(filename, content, content_type)` tuple and change only the values:

```python
import anthropic

client = anthropic.Anthropic()

image_file = client.files.upload(
    file=("kitchen.png", open("kitchen.png", "rb"), "image/png"),
)
print(image_file.id)
```

The returned object's `id` is the file ID that goes into later messages. A file can be up to 500 MB. The Files API is out of beta: `client.files` needs no beta header but requires Python SDK 0.124.0 or later. It is not available on Amazon Bedrock or Google Vertex AI.